# How to list Dream activity and cost report views with the Compliance API

A Dream is an asynchronous memory-consolidation job. The Claude Compliance API records three events in a Dream's life, and the same feed shows when the cost report was viewed. Both are available from `GET /v1/compliance/activities`.

**1. Choose the types.** Use `platform_dream_created` for new Dreams, `platform_dream_cancelled` for Dreams cancelled before they completed, and `platform_dream_archived` for archived ones. Add `platform_cost_report_viewed` for views of the cost report.

**2. Filter the request.** Pass the types in `activity_types[]`, which cannot be combined with `exclude_activity_types[]`.

```
GET /v1/compliance/activities?activity_types[]=platform_dream_created&activity_types[]=platform_dream_cancelled&activity_types[]=platform_dream_archived&activity_types[]=platform_cost_report_viewed
```

**3. Read every page.** A page can hold fewer than `limit` activities while `has_more` is `true`, so continue until `has_more` is `false`.

**4. Group Dream activities by `dream_id`.** All three Dream types carry this tagged ID, which looks like `drm_01HX...`. Collecting activities with the same value gives the recorded history of one job.

**5. Read `workspace_id` with care.** On Dream activities this optional field, such as `wrkspc_01HX...`, identifies the workspace that the Dream belongs to. For organization-scoped credentials it holds the organization's default workspace, so seeing the default workspace does not prove that a workspace-scoped credential was used.

**6. Expect less from cost report views.** A `platform_cost_report_viewed` activity has no fields of its own. It carries only the common ones: `actor`, `id`, `created_at`, `organization_id` and `organization_uuid`. It has no `workspace_id`, so these views cannot be grouped by workspace the way Dreams can.